The outbound document check, defined in `shared/secret-config.md` of Claude for Manufacturing, is applied by the `supplier-quote-request` skill to every supplier email, just as it is to the RFQ package. Each draft block is read alone and rejected if it holds any other supplier's name, any unit price, PO number or total from purchase-order history, or a target price. It is also rejected for any rate from an `MFG_*` variable or the plant profile, or for anything about other bids.